Anthropic's "Finishing work" system prompt text for Claude Fable 5.2 distinguishes ordinary obstacles, such as errors and timeouts, from deliberate blockers. A deliberate blocker is something a person clearly decided on: a file marked not to be touched, access withheld on purpose, or a safety guardrail. The text tells the model to leave such a blocker alone, say plainly what it found, and look for another safe way to finish. It treats stopping as very rarely merited, as when the task needs user input or the blocker is deliberate. Confirmation for risky or destructive actions still applies.